New engineers on Arjun's team keep asking him the same things about the card element: when to use which style, what settings it accepts and how it looks while content loads. He would rather hand them a single reference page.

The command `/design-system document [component]`, from the design-system skill in Anthropic's Design plugin, follows a template built for such a page. It begins with a description of what the component is and when to use it. A variants table says when to use each variant, and a props table lists property, type, default and description. A states table covers default, hover, active, disabled and loading, each with its visual and its behavior. The page then gives accessibility details, a table of do's and don'ts, and a framework-appropriate code example. Arjun puts the card's name in place of `[component]`.